The `marketing-monday` skill in Anthropic's Small Business plugin uses a different default time window for each part of its weekly growth briefing. The growth pulse, which is the performance check produced by the `growth-pulse` skill, covers the last 7 days. Reviews cover the last 90 days. The competitor watchlist, the owner's saved list of competitors, is checked for the period since the last run.